A dental-supply distributor named Priya worries that a weekly growth briefing might answer a bad review, email a lapsed customer, or cut a price while she is on the road. The marketing-monday skill in Anthropic's Small Business plugin sets approval gates that must hold against each of these. No public review response posts without per-review approval, so Priya approves each reply individually. No win-back message, meaning a note to bring back a customer who has gone quiet, is sent from this command; that job belongs to `/reactivate`. No pricing or campaign action is taken on competitor intel either. When the scan finds a rival's price move, the skill's instruction to Claude is "Recommend and stop," and the decision stays with Priya.